"It's only a local tool, not a server," argues Beatriz, a platform engineer who wants to postpone fixing a parser bug. The Claude Cookbook recipe "The vulnerability detection agent" (April 22, 2026), which runs `claude-opus-4-7` through the Python Claude Agent SDK, spells out the stakes for a similar program. In its refined sample threat model for the demo CLI `canary`, threat T10, post-exploitation blast radius, is rated critical because `canary` runs with no sandbox. Code execution immediately gains the user's full ambient authority: SSH keys, browser cookies and session tokens, cloud CLI credentials in `~/.aws` and `~/.config/gcloud`, and persistence through `~/.bashrc`, user-level cron, user systemd units or login items. The likelihood is high, conditional on one of the memory-corruption bugs T1, T2 or T3 being exploited first.